Each nightly report from a fleet-maintenance dashboard ends with a footer naming the Claude model that drafted it. The footer currently prints a raw identifier, and managers would prefer something readable. The developer was about to write a lookup dictionary by hand.

No dictionary is needed, because the Claude Models API returns a model's metadata, including a friendly name. In the Python SDK, `client.models.retrieve` takes one model ID and fetches that model's object:

```python
m = client.models.retrieve("claude-opus-4-8")
m.id             # "claude-opus-4-8"
m.display_name   # "Claude Opus 4.8"

footer = f"Drafted by {m.display_name}"
```

The two fields serve different readers. `m.id` is the exact model ID, the string that API requests need. `m.display_name` is the human-friendly label, so the footer reads "Drafted by Claude Opus 4.8". Both are attributes read with dot notation.